**The `--tui` flag of the MCP Inspector**

Passing `--tui` to the `@modelcontextprotocol/inspector` package starts the MCP Inspector's terminal interface, called the TUI. A server command written after the flag is treated as an ad-hoc stdio server, meaning a Model Context Protocol server given directly on the command line. Here the server command is `node build/index.js`:

```bash
npx @modelcontextprotocol/inspector --tui node build/index.js
```